The ToolUniverse MCP is an integration that gives Claude access to a library of 600+ vetted scientific tools. Researchers use these tools to explore large hypothesis spaces, compare competing hypotheses and iterate through fast-to-slow cycles of analysis. The integration is available as a desktop extension in the Claude Desktop App, and it relies on Claude's ability to use local connectors via a desktop extension. ToolUniverse itself is an ecosystem for building AI scientists and AI agents for science that work together with researchers.